**`assistant_response` events that carry `tool_use_id`**

In Claude Code v2.1.332 or later, a `claude_code.assistant_response` OpenTelemetry event with a `tool_use_id` records a message Claude sent with a tool. Its `response` attribute holds the message text from a successful call to `SendUserMessage` or Cowork's `mcp__cowork__send_user_message`. Claude Code logs the event before `PostToolUse` hooks run, and the `tool_use_id` equals the one on the call's tool result event. You receive these events only while response text is included, for example with this setting:

```bash
export OTEL_LOG_ASSISTANT_RESPONSES=1
```